Long tasks in Claude Code can produce many permission prompts, and answering them all leads to prompt fatigue. One permission mode addresses this by having a classifier model review Claude's actions rather than you, so everything runs with safety checks in the background, apart from the actions that no mode auto-approves. That mode is auto mode, config value `auto`, and you can select it like this:

```
claude --permission-mode auto
```